**Q: I've worked in one model organism for years and would rather commit to it than to a single question. Does the parameter fixation skill have an example of that working?**

It does. The Parameter Fixation Strategy skill in Anthropic's bio-research plugin uses a *Drosophila* neurobiologist as its example of a well-constrained project. The *Drosophila* nervous system is fixed, meaning it stays constant, while the specific questions and methods float and may change.

The skill gives two reasons this arrangement works: the scientist has deep expertise in the system, and many tools are available. What it enables, according to the skill, is pursuing the most impactful questions as the field evolves.